Claude in Claude.ai can flag problems while it verifies a paper's statistics against the raw data, and the user can name the kinds of problem to look for. Useful examples to put in the prompt are tests that are wrong for the data type, sample sizes that don't add up, and p-values that seem mathematically questionable. This request goes alongside the claim-by-claim comparison of reported and recalculated values.